A Claude Enterprise chat may show that Claude handed a task to a subagent in a cloud session, what result came back, and which files or artifacts the subagent produced or sent, yet show none of the web or connector calls in between. The Compliance API places those calls elsewhere, without labeling them as the subagent's. Coverage has a limit: if the subagent ran a skill or a further subagent, the calls inside may be absent. The place to look is the remote session transcript.